**Q: I have three subagents that all need our security review procedure. Should I just paste it into each one's system prompt?**

Create a Skill instead. Anthropic's guide "Skills explained" (March 5, 2026) advises that when multiple agents or conversations need the same expertise, such as security review procedures or data analysis methods, you should capture it as a Skill rather than build it into individual subagents. A Skill is a folder of instructions, scripts and resources that Claude loads when it is relevant to a task. A subagent is a specialized assistant with its own context window, system prompt and tool permissions. The guide's reasoning is that Skills are portable and reusable, while subagents are purpose-built for specific workflows.